A neighborhood gym's text-reply bot has used Claude Haiku 3.5 since it was built. The freelancer who maintains it is asked whether the bot can be left alone, and checks the model's status on the Claude API.

Anthropic announced the deprecation of Claude Haiku 3.5 on December 19, 2025. Retirement followed on February 19, 2026, after which requests to `claude-3-5-haiku-20241022` on the Claude API returned an error. At that date the model remained available on Amazon Bedrock and Google Cloud.

For a bot that calls the Claude API directly, leaving it alone is not an option. Anthropic's recommended upgrade from Claude Haiku 3.5 was Claude Haiku 4.5, so the freelancer needs to point the bot at a supported model such as that one.